A shift supervisor opens the overnight report before the morning meeting. One machine is spelled differently in the maintenance export and the ERP export, and nobody was awake to confirm that the two names mean the same thing. She needs to know how far to trust the figure.

In Claude for Manufacturing, the unattended overnight run is Chain 3. Where an attended run would ask before relying on something, the plugin's `approval-gates.md` file tells Chain 3 to do three things, because it cannot ask, must not block and must not decide for the user.

First, it shows the result labelled provisional, so the page is still useful at the 6am meeting. Second, it shows both sides verbatim, in the spelling each data source actually used. Third, it lists what it relied on as proposed, awaiting approval, so that she can accept or reject it when she reads the page.